**Q: How does the `/claim-chart` skill in Anthropic's litigation-legal plugin handle asserted dependent claims?**

A: Step 4, titled "execute, don't gesture," tells Claude to produce actual rows for every asserted dependent claim, not a placeholder note. Each row charts the additional limitations against the target and notes the parent dependency. According to the skill, infringement or invalidity of the dependent requires the parent's. The row format is:

```markdown
| [#] | Element (verbatim) | Accused feature (or prior-art disclosure) | Evidence (pin-cited) | Mapping | State | Verified |
|---|---|---|---|---|---|---|
| 2 [add'l] | "wherein the barb extends at an angle of 15° to 30° from the body axis" | AnchorFast Mini barb angle 18° per [CM-AM-2026-03 Fig. 4 + §2.3] | [CM-AM-2026-03 §2.3] "barb angle 18° ±2°" | literal-construction-dependent | mapped | ☐ |
```